**Worked example: running Claude Code in worktrees made with Git**

A developer on macOS needs to fix a bug on the existing branch `fix-issue-456` while building a feature on a new branch. Both working directories should sit beside the repository. An existing branch and a location outside the repository are the two cases where you create the worktree with Git directly in place of Claude Code's `--worktree` flag:

```bash
git worktree add ../project-bugfix fix-issue-456
git worktree add ../project-feature-a -b feature-a
```

She enters the feature worktree and starts Claude:

```bash
cd ../project-feature-a
claude
```

The directory has its own files and branch. It shares with the main checkout what a `--worktree` worktree would: the `.git` directory, project-scope plugins, permission approvals, and untracked skills, agents and commands, each under its own conditions.

When Claude asks to run a Bash command, she selects "Yes, and don't ask again". Claude Code stores that rule in the main checkout's `.claude/settings.local.json`, so it also covers the bugfix worktree and outlasts this one. On Windows, or in another case where Claude Code doesn't use the repository root, the rule would have stayed with the worktree where she approved it.

After finishing, she checks what exists and removes the feature directory:

```bash
git worktree list
git worktree remove ../project-feature-a
```

Removal deserves more care for a worktree that `--worktree` created. Suppose she removes one named `feature-auth` this way and later runs `claude --worktree feature-auth` again. Claude Code overwrites the `worktree-feature-auth` branch without looking for unmerged commits. Pushing or merging beforehand avoids the loss, and asking Claude to run `git fsck --no-reflogs` is the way to look for commits already lost.